Meeting minutes from a city council's transcription service, written in Go, now reach their token cap sooner. `MaxTokens` was sized a while ago to fit a typical session on Claude Sonnet 4.5, and the service has since moved to Claude Sonnet 5.6.

The cause is the tokenizer, which turns text into tokens. Moving to Claude Sonnet 5.6 from Claude Sonnet 4.6, Sonnet 4.5, Sonnet 4 or Haiku 4.5 makes the same text produce about 30 percent more tokens, depending on the content. A cap that once fit the minutes now covers less text.

Two things need revisiting. One is the output cap, named `max_tokens` in the API, `MaxTokens` in Go and C#, and `maxTokens` in Java and PHP. The other is the cost estimate: the price per token is lower than on Claude Sonnet 4.5, but more tokens are counted. Real transcripts show the actual increase.